**Q: I thought fork subagents were only on by default in the terminal. Do SDK sessions get them too, and can I switch them off?**

They do since version 0.3.302 of the TypeScript Claude Agent SDK. That release turned fork subagents, the ones with `subagent_type: "fork"`, on by default in SDK sessions, which matched how the terminal already behaved. The change did not take away `run_in_background`; it was still offered.

If you don't want fork subagents in your SDK sessions, this setting turns them off:

```
CLAUDE_CODE_FORK_SUBAGENT=0
```

Without it, an SDK session on 0.3.302 has them enabled.